**Q: When a Claude Code skill pulls in command output with the `!` backtick syntax, will I get an approval prompt like I do for Claude's normal shell commands?**

You won't. Injected commands, the `` !`<command>` `` placeholders that run before the skill content reaches Claude, never prompt for permission while the skill renders. Claude Code instead checks each one against your permission rules before it runs.

If a deny rule matches the command, the invocation aborts with this message:

```text
Shell command permission check failed for pattern "..."
```

Because there is no prompt to answer, the outcome is decided by the rules already in place. Outside auto mode, any result other than allow also aborts the invocation, so commands that no rule matches need pre-approval, for example through the skill's `allowed-tools` frontmatter.